**Questions from a platform engineer about Claude prompt caching across clouds**

*We call Claude through more than one provider. Does prompt caching work on each?*

For the Messages API, yes. Prompt caching, which reuses an already processed prompt prefix to cut cost and latency, has status Available on the Messages API for all models on Amazon Bedrock, Amazon Bedrock (bedrock-runtime), Claude Models on Google Cloud (Google managed), and Microsoft Foundry. It is equally Available on the Messages API, again for all models, on the Claude API, Claude Platform on AWS, and Claude Models on Google Cloud (Anthropic managed).

*What about Managed Agents?*

The Claude API, Claude Platform on AWS, and Claude Models on Google Cloud (Anthropic managed) offer prompt caching in Managed Agents with status Beta, for all models. The two Google Cloud offerings fall into different groups, so check whether yours is Anthropic managed or Google managed.

*Do I switch caching on the same way in both products?*

No. A Messages API request caches only when you opt in with `cache_control`, either as one top-level field or on particular content blocks. In Managed Agents, caching is always on.

*How long do Managed Agents cache entries last?*

They use a 5-minute lifetime by default.

*How can I tell that an agent session is using the cache?*

Look at the session's usage, where both cache reads and cache writes appear. For a Messages API call, the comparable signals are the `cache_creation_input_tokens` and `cache_read_input_tokens` fields in the response.